Product counsel at a consumer app company is tired of drafts that run far longer than his reviewers will read. He wants an assistant's risk write-ups for new launches to match the length and approval path his team already uses.

Anthropic's privacy-legal plugin, in the claude-for-legal repository, collects these preferences during Part 3 of its cold-start interview. It asks three things about privacy impact assessments (PIAs):

- What triggers a PIA: every new feature, or only certain categories?
- How long is a good PIA, "two pages or twenty"?
- Who signs off: the user alone, or a review committee?

His answers carry forward. The `/pia-generation` skill uses the trigger, format, depth and sign-off as the default template for every PIA it drafts. If he answers that short assessments are the norm, that depth becomes the starting point for later drafts, which remain drafts for attorney review.